**Sanity-check request before I build anything bigger**

*Experienced .NET dev, new to Claude. Give me the shortest call that waits for a complete reply so I can confirm my setup works.*

With the Anthropic C# SDK, describe the request in a `MessageCreateParams` and await `client.Messages.Create`, the non-streaming method:

```csharp
using Anthropic;
using Anthropic.Models.Messages;

AnthropicClient client = new();

MessageCreateParams parameters = new()
{
    MaxTokens = 1024,
    Messages = [new UserMessageParam { Content = "Hello, Claude" }],
    Model = Model.ClaudeOpus5_6,
};

var message = await client.Messages.Create(parameters);
```

The request sets three properties: `MaxTokens`, a `Messages` collection holding one `UserMessageParam`, and `Model`. Both `using` lines belong at the top of the file. The client also needs a credential, such as `ANTHROPIC_API_KEY` in the environment, since the Claude API returns 401 without one.